Tomorrow morning, Aisha meets a client's leadership team for the first time since inheriting the account from a colleague. She has outside information about the company in one place and her own firm's records and past conversations in another, and she needs a single picture.

The ZoomInfo connector for Claude runs deep account and contact research that combines ZoomInfo's market data with the user's own CRM (customer relationship management system) and conversation history. ZoomInfo's listing says this research is built for meeting prep, deal reviews, stakeholder mapping and relationship intelligence. Aisha's case is meeting prep, with some stakeholder mapping, which means working out who is involved on the client's side. She can ask Claude to research the account or a particular person, and the connector's tools include `account_research` and `contact_research`.